Zero data retention (ZDR) does not apply to Claude Managed Agents (beta), with one exception: self-hosted Managed Agents under Legacy ZDR. A Managed Agents session is a stateful resource. Its transcript persists until you delete it, so removing a transcript is an action that you take yourself.